**Q: I'm new to this. When Claude splits my project into threads, do they know the same things? And can my coworkers see the project?**

In the new version of Claude projects (public beta on Team and Enterprise plans), Claude starts a thread for each piece of the work you describe, and all of those threads share the project's instructions. Cloud threads get one more thing at the start: the project's memory. Files are kept in the part of the project called Context.

Your coworkers can't see it. A new project is private to the person who created it, and new projects aren't shared with other members of the organization.